While prototyping a star-chart explainer for an astronomy club, a developer runs the Claude TypeScript SDK inside the browser and starts hunting for a place to attach the special header that browser calls need. The SDK has an option for that. Setting `dangerouslyAllowBrowser` to `true` makes the TypeScript SDK send `anthropic-dangerous-direct-browser-access: true`, which the Claude API requires before it accepts a cross-origin (CORS) request sent directly from a browser.

The option exposes the API key to everyone who uses the page, since they can read it in the page's code. Exposing a key this way is acceptable only in certain cases, and the usual design keeps the credential on a back end.

It also can't get past organization or workspace settings that block browser requests, such as legacy zero data retention (Legacy ZDR) or HIPAA readiness. Under those settings, the API returns a 401 `authentication_error`.